**Q: Can a prefill be layered with structured outputs or extended thinking on Claude Opus 4.5? I'd assume both combos either work or both error out.**

They behave differently. On Claude 4.5 and earlier models, a Messages API request that ends with a prefill (your own final `assistant` message) runs into these two limits:

- **Structured outputs:** setting `output_config.format` in the same request gets a 400 error, and the error's `message` gives the cause.
- **Extended thinking:** setting `thinking.type` to `enabled` triggers no error. The API handles the request as though thinking were off, and the response contains no `thinking` block.

The second case is the easier one to miss, because the call succeeds. If you need thinking or schema-following output, leave the prefill out and end `messages` with a `user` message.